**Billing a customer without a current authorization**

Two situations lead to one HTTP 403 error in the Claude API's User Profiles, the feature with which a platform registers its end customers. In the first, the caller has not been authorized to bill the customer behind the request's profile by that customer. In the second, the request's credential relies on an authorization that has ended. A caller cannot tell from the response which situation it is in. Both are reported under this code:

```
error_code: "user_profile_billing_not_authorized"
```